**New here and reading old tickets. One says Claude Haiku 3 was "deprecated," another says "retired." Same event?**

They were two events about two months apart. The deprecation of Claude Haiku 3 (`claude-3-haiku-20240307`) was announced on February 19, 2026. That announcement scheduled the retirement for April 20, 2026 and recommended migrating to Claude Haiku 4.5.

The retirement then took place on April 20, 2026 as planned, and from that date all requests to `claude-3-haiku-20240307` returned an error. So the February ticket recorded the advance notice and the April ticket recorded the shutdown. On both dates, Anthropic named Claude Haiku 4.5 as the model to move to.